**Q: I want to see exactly which tool calls Claude Code made in a session. Do I have to set up logging, and how do I find the log?**

No setup is needed, because Claude Code logs everything to transcript files that show tool calls and responses. Every hook receives a `transcript_path` field in its stdin JSON, pointing to a JSONL file with the full session history. To keep track of where each transcript lives, add a SessionStart hook, which fires when a session begins or resumes, and have jq append the path to a log:

```json
{
  "hooks": {
    "SessionStart": [
      {
        "hooks": [
          {
            "type": "command",
            "command": "jq -r '\"Session: \" + .transcript_path' >> ~/.claude/sessions.log"
          }
        ]
      }
    ]
  }
}
```

Each session's transcript location then appears in `~/.claude/sessions.log`.